Messages API calls made through the SDK client stay as they are when you switch from Claude Models on Google Cloud (Anthropic managed) to Claude Models on Google Cloud (Google managed). Two exceptions apply. Features that the Google managed offering doesn't support need checking, and IDs of models earlier than Claude 4.6 swap the hyphen before the snapshot date for `@`, so `claude-haiku-4-5-20251001` is written `claude-haiku-4-5@20251001`. Requests sent with cURL change more than SDK code does: the URL, the headers, and the body all need to be replaced.